A support engineer runs `/clear` in her terminal, types a question for Claude Code at once, and sees it wait instead of going out. In the pause she spots a typo.

The wait comes from her `SessionStart` hooks, handlers that Claude Code runs when a session begins. After a terminal session starts, or after `/clear` in one, Claude Code sends the prompt only once the synchronous `SessionStart` hooks finish. The purpose is for Claude to have their context when it reads the prompt. Pressing `Esc` during the wait takes the prompt back into the input, where she can fix the typo.

One exception applies to plugins. If a plugin finishes loading after the session starts, her prompt can reach Claude without the context from that plugin's hooks.